**Worked example: one code change followed through TestChimp MCP**

Suppose a developer changes part of an application and uses TestChimp MCP, the TestChimp listing in the Claude marketplace, to handle testing from Claude. The capabilities that the listing describes apply to the change as follows.

*The plan.* The developer's test plans are already in the repository, because TestChimp MCP stores them there as Markdown.

*The gap.* If the changed area lacks coverage, TestChimp MCP writes a Playwright test for it or fixes one that exists.

*The run.* Smart-Smoke, TestChimp's way of selecting tests, executes just the tests relevant to this change and leaves out the ones that are not.

*The review.* A test that an agent has patched is flagged so that a person can review it.

*The release question.* Release readiness is checked against two things, the verified tests and the open issues.

Several tools named in the listing have names that match the objects in this workflow. Three create items: `create-issue`, `create-test-scenario` and `create-user-story`. Others read or compare information: `get-issue-details`, `fetch-execution-report`, `get-execution-history`, `get-api-operation-detail` and `compare-perf-to-baseline`. For the developer in this example, the human review flag is the point where a person examines what an agent changed in a test.